**Cloning an assistant for one unusual request**

Whenever a broker asks for a luxury tone, a real-estate listing writer copies its whole assistant definition, edits one paragraph of instructions, uses the copy once and abandons it.

Claude Managed Agents has a better fit. `model`, `system` and `tools` are set on the agent object, the persistent definition created with `client.beta.agents.create` in Python. A session can override them through the `agent_with_overrides` form of its `agent` parameter, and the override holds for that session only.

The listing writer therefore keeps one agent with its standard system prompt. Ordinary jobs pass `agent=agent.id` to `client.beta.sessions.create`; the luxury job uses `agent_with_overrides` to supply a different `system`. An agent must still exist beforehand. The exact Python fields of that form should be looked up in the SDK repository or the docs page on overriding agent configuration, not guessed from cURL or another SDK.